`results.jsonl` is an on-disk input to the built-in adapter in Claude Platform's hillclimb eval reporting, and `adapter.load()` is forgiving about how it is written. The case id in that file can be named `case_id`, `id` or `prompt_id`. The hillclimb v2 schema does not govern this input: it describes what the adapter produces for the renderer, and it is not a requirement on what the adapter reads.